Launch is close, and you need to know whether the plan addresses the EU rollout, but you would rather not read it again. A bare yes or no gives you little to go on, so ask for the passage as evidence. The Slack message `@Claude does the launch plan cover the EU rollout? Quote the relevant section if it's there.` does this with Claude Tag, provided the channel has the connection needed to search the source holding the plan.